**Q: What does a mid-conversation tool definition look like on the Claude API? And how do I take a tool away again?**

Send the beta header `inline-tools-2026-09-15` and append a `role: "system"` message holding a `tool_addition` block. The block's `tool` field has the type `tool_definition`, and its `definition` contains the complete entry you would otherwise have placed in `tools`: name, description and `input_schema`. The `tool` value looks like this:

```json
{
  "type": "tool_definition",
  "definition": {
    "name": "lookup_order",
    "description": "Look up an order.",
    "input_schema": {"type": "object"}
  }
}
```

Withdrawal doesn't need a definition. Append another `role: "system"` message containing a `tool_removal` block that identifies the tool by reference. In both cases the top-level `tools` array stays as your first request sent it.